One helper method in a quiz-authoring platform touches every field of Claude's reply right after it arrives, purely to flush out malformed data early. The .NET team is tired of maintaining it.

Response validation in the Anthropic C# SDK replaces the helper. By default, a response that doesn't match the expected type (a rare event) causes `AnthropicInvalidDataException` only when the affected property is directly accessed. Three options check upfront that a response is completely well-typed. In the examples, `parameters` is a `MessageCreateParams`.

Call `Validate` on a response:

```csharp
var message = await client.Messages.Create(parameters);
message.Validate();
```

Turn on `ResponseValidation` for the client:

```csharp
AnthropicClient client = new() { ResponseValidation = true };
```

Or enable it for a single call through `WithOptions`, which doesn't change the original client:

```csharp
var message = await client
    .WithOptions(options =>
        options with { ResponseValidation = true }
    )
    .Messages.Create(parameters);
```